**`CLAUDE_CODE_RESUME_INTERRUPTED_TURN_MAX_AGE_MS` in Claude Code**

`CLAUDE_CODE_RESUME_INTERRUPTED_TURN_MAX_AGE_MS` sets how old, in milliseconds, the last transcript message may be for an interrupted turn to be continued on resume. It qualifies `CLAUDE_CODE_RESUME_INTERRUPTED_TURN`, the variable that resumes a session that ended mid-turn. Set it when scripts restart long-running agents, so that a stale prompt isn't acted on. Unset or `0` means no age limit for most turns, although a turn that ended in an API error gets a six-hour limit. A negative or non-numeric value applies a one-hour limit. Claude Code v2.1.211 or later is required.